**How to Complete Subskill 1 of the Prior Authorization Review Skill**

These steps describe how a run of Intake & Assessment, the first subskill of the Prior Authorization Review skill in the anthropics/healthcare repository, reaches completion.

**1. Configure the connectors first.** The skill cannot function without its CMS Coverage, ICD-10 and NPI MCP connectors. With any one of them unavailable, Claude is instructed to show an "MCP Connector Unavailable" error, refer you to the README Prerequisites, leave the subskill and go back to the main menu.

**2. Work through the quality checklist.** Before completion, confirm these nine items:
- The request ID has been generated.
- Provider credentials are verified.
- ICD-10 codes are validated with details.
- CPT/HCPCS codes are validated via the CMS Fee Schedule.
- A coverage policy is identified, or documented as not found.
- All policy criteria are evaluated.
- A recommendation is generated.
- The assessment file is created with valid JSON.
- The audit justification document is created with all citations and evidence.

**3. Check the two output files.** The consolidated assessment is in `waypoints/assessment.json`. The detailed medical necessity justification meant for audit is in `outputs/audit_justification.md`.

**4. Read the summary and answer the prompt.** At Step 9, Claude is told to report the request ID, the member, the service, the matching policy, how many criteria were met, overall confidence, the recommendation and the files it created. It then asks whether you are ready for Subskill 2. Answer Y to hand back to the orchestrator, which executes Subskill 2, or N to save state and exit.